When a Claude Platform organization stays unlinked after you refresh a linked cloud account (an AWS account, Google Cloud project, or Azure subscription), read the message on screen before doing anything else, since the wording decides the fix. A not-found message calls for trying again in a few minutes if the organization is new. A message about management under another profile calls for signing in as that organization's admin or contacting Anthropic support. Both messages come from clicking **Refresh** in the Verification Portal.